**I was under the impression that every agent update in Claude Managed Agents has to state the current version. Must my one-off script look it up first?**

It doesn't have to, because `version` is optional in UpdateAgent (`POST /v1/agents/{agent_id}`, or `client.beta.agents.update` in the Python and TypeScript SDKs). Leave it out and the update is unconditional, with no version check at all.

Be aware of what that costs you. The behavior is last-write-wins, so if another person or process updates the same agent around the same time, the later write prevails. For a script that is the only writer, this is fine. Where several writers exist, supply `version` (1 or higher) to get optimistic concurrency, where a mismatched version returns 409. The endpoint is beta and needs `anthropic-beta: managed-agents-2026-04-01`, which the SDKs set.